Timing middleware in the Anthropic SDK measures attempts, and an API call may contain more than one attempt. Middleware is the hook that runs around an HTTP request, and the SDK sends each of its automatic retries through every registered middleware again. A call that is retried once therefore yields two measurements. Logging middleware behaves the same way and writes its output once for each attempt. The application code that made the call gets its result from the SDK only after the last attempt.